A lecturer preparing a seminar on how trainees pick research questions is curious whether the approach he has been trying grew out of classroom teaching. The approach comes from the scientific-problem-selection skill in Anthropic's bio-research plugin, which helps scientists pitch ideas, troubleshoot stuck projects and ask strategic questions. The skill names a university course as part of its origin: it notes that it is based on BIOE 395, taught at Stanford University. That note appears alongside its foundational reference, the 2024 Cell paper by M.A. Fischbach and C.T. Walsh, "Problem choice and decision trees in science and engineering." For his slides, the lecturer can therefore give two attributions: the paper (Cell, 187, 1828-1833) and the Stanford University course BIOE 395.